**Migration guide: moving a Python SDK service onto Linked billing**

A service that already calls the Claude API can shift usage charges to customers' own Claude organizations with Linked billing, which is in beta. Review four areas first.

**Models.** Each model must be supported. The list is `claude-fable-5-2`, `claude-mythos-5-2`, `claude-fable-5-1`, `claude-mythos-5-1`, `claude-fable-5`, `claude-mythos-5`, `claude-mythos-preview`, `claude-opus-5-6`, `claude-opus-5-5`, `claude-opus-5`, `claude-sonnet-5-6`, `claude-sonnet-5-5`, `claude-sonnet-5`, `claude-haiku-5-5`, `claude-haiku-4-5-20251001`, `claude-opus-4-8`, `claude-opus-4-7`, `claude-opus-4-6`, `claude-sonnet-4-6` and `claude-opus-4-5-20251101`.

**Credentials.** The SDK now authenticates as your operator service account through federation settings in environment variables, including `ANTHROPIC_IDENTITY_TOKEN_FILE` for the federation JWT's file. Remove the old `ANTHROPIC_API_KEY`, and `ANTHROPIC_AUTH_TOKEN` too, because either one wins over federation.

**Profiles.** A user profile is a record in your organization representing a customer. Existing profiles are linkable unless archived, and they keep their IDs and usage history. Map them before the first link: teams sharing one Claude organization share one profile, and teams with separate organizations need a profile per organization. The customer chooses the organization at approval, so ask them. Create any missing profile once and store its ID:

```python
client = anthropic.Anthropic()

profile = client.user_profiles.create(
    name="Example Customer Inc.",
    external_user_details={"reference_id": "cust_2abc3def"},
)

print(profile.id)
```

If Anthropic has limited your organization to billing customers, also send `"access_type": "passthrough"`.

**Beta header.** Add `user-profiles-billing-2026-10-01` to requests that send `billing_policy`. Other requests don't need it.